**`GET /v1/organizations/connectors` gives me 404. Why?**

Look at your headers first. That path belongs to the Admin API's Connectors API, which is in beta for Claude Enterprise organizations. Each request has to include `anthropic-beta: ce-connectors-2026-09-16`, and the endpoints answer 404 Not Found when it's missing. A complete call looks like this:

```bash
curl --fail-with-body -sS \
  "https://api.anthropic.com/v1/organizations/connectors" \
  -H "x-api-key: $ANTHROPIC_COMPLIANCE_ACCESS_KEY" \
  -H "anthropic-version: 2026-10-21" \
  -H "anthropic-beta: ce-connectors-2026-09-16"
```

The example authenticates with a Compliance Access Key, which works for reads when it has `read:compliance_org_data` and the Compliance API is on. Eligibility is a separate matter: the Connectors API isn't offered to organizations that have HIPAA readiness enabled, so adding the header doesn't make it available to them.